Claude Enterprise MCP tunnels protect one stretch of the data path: traffic between Anthropic and the tunnel stack in your network. The tunnel's TLS session, which is encryption from Anthropic to your proxy, spans only that hop, where Model Context Protocol (MCP) requests travel with the credentials inside them. Two hops fall outside the session. One runs from the member's app to Anthropic, and the other runs from your proxy to the MCP server.